# Decision guide: keep or replace a bucket after `already_registered`

This guide covers Amazon S3 buckets registered as External Storage through the Admin API, for customer-owned storage with Enterprise Frontier Safeguards (EFS, in beta). Use it when a request fails and `error.details.failed_checks` holds one object with `check` set to `already_registered`.

## What the check means

Either another Anthropic organization has used part of this setup, or the bucket name is in use in a different AWS account. An organization having been deleted doesn't rule it out, since its External Storage can still count as a use.

## If the activate request failed

**Has another organization used this AWS account?**

- *Yes.* The account can stay. Verify that the setup file you deployed is the one for this bucket, then call activate again.
- *No.* Choose a new bucket name, give that bucket its own key and roles, and register it.

**Did the second activation fail the check again?** Move to a new bucket name with a separate key and roles, and register the new bucket.

**Did the new bucket fail identically?** Tell your Anthropic account team.

## If the attach request failed

Attaching a bucket to a workspace can hit the same check. The response depends on which field the check failed for:

| Field | Action |
| --- | --- |
| `safeguards_storage` | Follow the activation steps above. |
| `transcripts_storage` | Contact your Anthropic account team. |

Role naming adds one more possible cause at this stage. When your IAM roles have fixed names, such as `anthropic-efs-ingest`, an `already_registered` failure at attach can also indicate that another organization has used this AWS account.